# Test plan: a Flask receiver for Claude Managed Agents webhooks

This plan covers a Python route that receives webhooks from Claude Managed Agents (beta). It needs `pip install "anthropic[webhooks]"` and `ANTHROPIC_WEBHOOK_SIGNING_KEY` in the environment, which the client reads. `notify_user` is the application's own function, and `seen` stands in for a persistent store.

```python
from flask import Flask, request
import anthropic
import standardwebhooks

client = anthropic.Anthropic()
app = Flask(__name__)
seen = set()


@app.route("/webhook", methods=["POST"])
def webhook():
    try:
        event = client.beta.webhooks.unwrap(
            request.get_data(as_text=True),
            headers=dict(request.headers),
        )
    except standardwebhooks.WebhookVerificationError:
        return "invalid signature", 400

    if event.id in seen:
        return "", 204
    if event.data.type == "session.status_idled":
        session = client.beta.sessions.retrieve(event.data.id)
        notify_user(session)
    seen.add(event.id)
    return "", 204
```

| Case | Input | Expected result |
| --- | --- | --- |
| Valid delivery | `session.status_idled` (the agent awaits input) | The session is fetched by `event.data.id`, and `204` acknowledges it, as any `2xx` would. |
| Bad signature | Wrong `webhook-signature` | `unwrap()` raises, and the route answers `400`. |
| Stale payload | More than 5 minutes old | `unwrap()` raises, and the route answers `400`. |
| Retry | Same `webhook-id`, new `webhook-timestamp` | Verification passes, because the timestamp is regenerated per attempt. |
| Duplicate | An `event.id` already handled | No second notification is sent. |
| Reordering | `session.status_idled` ahead of an earlier `session.outcome_evaluation_ended` | State comes from the fetched session, so it stays correct. |

Fixtures should include all three headers that real deliveries carry: `webhook-id`, `webhook-timestamp` and `webhook-signature`. The `webhook-id` value must equal the payload's top-level `event.id`, which identifies the event and stays fixed across attempts.

`unwrap()` verifies and parses in one call. The helper exists in every Anthropic SDK except C#; Go spells it `Unwrap()` and Rust calls it `verify()`.